**When revoking an access token leaves the connection in place**

Normally, passing an access token to the Claude Platform OAuth (beta) revocation endpoint ends the whole connection it belongs to. For one group of connections only the token itself ends, so the app has to name the target with `connection_id` (an `ocon_` ID) or `user_profile_id` (a `uprof_` ID). Their access tokens might also outlast the connection and remain usable until expiry. These are the connections that were approved with the deprecated `org:billing_attribution` scope.